`event_hooks` are callables registered on the HTTP client that an application passes to the `anthropic` Python SDK as `http_client`. Under SDK 1.x, the `request` and `response` arguments they receive are types from `httpx2`, the maintained fork of `httpx`. Because the attributes match those of `httpx`, a hook's body keeps working. What has to change is any annotation or `isinstance` check in the hook that names `httpx.Request` or `httpx.Response`.

```python
# 0.x
def on_request(request: httpx.Request) -> None:
    ...

# 1.x
def on_request(request: httpx2.Request) -> None:
    ...
```